Viewing two org-owned wallets across all time in the TRES Finance ledger requires no start or end date, only the all-time mode and the wallet IDs separated by a comma:

```
?dateType=All%20time&internalAccounts=12345,67890
```

Finding a quarter's failed transactions that lack fiat takes an explicit custom range plus two true booleans:

```
?fromDate=2026-01-01&toDate=2026-03-31&dateType=Custom%20date&failedTransactions=true&missingFiat=true
```

Both query strings are worked examples from tres-ledger-link, a skill in the TRES Finance plugin for Claude Code.